**I run a support team and was wondering what N26's customer service setup looks like. Is there just a chatbot, or does Claude do something with the conversations as well?**

There are two layers in Anthropic's account of the digital bank N26. The one customers see is a virtual assistant that gives instant support in five languages and operates around the clock. The other runs behind the scenes, where Claude analyzes thousands of conversations each day. It summarizes those interactions and identifies trends, which helps N26 improve service quality.